Keeping details from being lost between a client conversation and the CRM is the goal that Orion sets for its follow-up capture. An advisor's meeting notes become a clean summary in which action items, owners and next steps are identified. The feature belongs to the Orion plugin for Claude, which connects Claude to the Redtail CRM and to Orion Connect portfolio accounting.